**Worked example: one maintenance run with the encryption key unavailable**

A Claude Enterprise organization uses a customer-managed encryption key. Its nightly job calls the Plugins API to take inventory, fetch files for review, retire a plugin, and adjust access. Tonight the key is unavailable, and the job makes four requests.

**1. List plugins** with `GET /v1/organizations/plugins`. The call succeeds, but the encrypted fields are `null` on every entry. Those fields are `display_name`, `description`, `manifest_version`, `release_notes`, and `components`. The job should not report these plugins as undocumented, because a `null` at this point cannot show that nothing was declared.

**2. Download an archive** with `GET /v1/organizations/plugins/{plugin_id}/versions/{version}/content`. The response is `400` with `cmek_key_disabled`. The alternative code for this request is `cmek_key_network_blocked`, also at status `400`, and both signal an unavailable key. The review waits.

**3. Delete a retired plugin** with `DELETE /v1/organizations/plugins/{plugin_id}`. The plugin is in the library marketplace, the one created by the organization's first upload, and the response is `400 cmek_key_disabled`. The job keeps the plugin on its to-do list. The delete did not happen, since the plugin's skills must be withdrawn from claude.ai beforehand and that requires the key.

**4. Change access** with `POST /v1/organizations/plugins/{plugin_id}/installation_settings/{target}`. Installation settings decide who can use an organization-owned plugin, and this request goes through normally.

On another night with the key unavailable, the list, the download, or the delete might have returned `503`, so the job handles that status as well.

An administrator restores the key the next morning. The job runs again: the list no longer hides the five fields, and the download and the delete are no longer blocked by the key.